Keeping analytics in sync with a changing product means noticing when telemetry coverage has gaps. One plugin in the Claude plugin marketplace does this automatically by watching commits and flagging those gaps. The component responsible is the background tracking watchdog agent, which ships with Product Tracking Skills alongside its seven slash-command skills.